**The user wants more work than the original budget covers**

Suppose an agent on Claude Opus 5.6 is midway through a job and the user widens its scope. The token target Claude was given at the start isn't locked in. On the following Messages API request, put a different value in the top-level `output_config`, under `task_budget`, the beta field (header `task-budgets-2026-03-13`) that tells Claude how many tokens its agentic loop has. Expect a prompt caching cost: cache entries written with the earlier budget no longer match, because the budget is rendered into the prompt itself.